**Rolling out company sign-in to a fleet of laptops**

Priya manages 300 developer laptops through MDM. Her company runs its own sign-in server for Claude Code, and she wants everyone to reach it without copying a URL from a wiki.

That server is the Claude apps gateway, a self-hosted service between Claude Code and the model provider. Priya puts three keys in the per-OS managed settings file, deployed through MDM or directly on disk:

```json
{
  "forceLoginMethod": "gateway",
  "forceLoginGatewayUrl": "https://claude-gateway.internal.example.com",
  "parentSettingsBehavior": "merge"
}
```

The first two keys make `/login` open directly on the **Cloud gateway** screen with the URL filled in. The third lets Claude Desktop deliver the gateway's egress allowlist to the Claude Code sessions it launches. A developer presses Enter to connect. The TLS fingerprint prompt still appears on first connect, so Priya tells her developers to expect it.